A PHP developer maintaining an outdoor wedding venue's booking site wants to inspect the current request settings while Claude works through tool calls, and occasionally add a message or alter a setting.

The PHP SDK's tool runner, in beta, runs tools and manages history, and it exposes its state through three methods. `getParams()` reads it, while `setMessagesParams()` and `pushMessages()` modify it. The runner is created with named arguments and iterated with `foreach`; `$getWeather` is a previously defined tool.

```php
$runner = $client->beta->messages->toolRunner(
    maxTokens: 1024,
    messages: [
        ['role' => 'user', 'content' => 'Give a detailed weather report for every major US city.'],
    ],
    model: Model::CLAUDE_OPUS_5_6,
    tools: [$getWeather],
    maxIterations: 10,
);

foreach ($runner as $message) {
    $current = $runner->getParams()['maxTokens'];
}
```

Calling either setter inside the loop makes the runner skip its automatic append of the assistant message and tool results. The conversation continues from the modified state, so the developer appends those messages if the turn should count.